A spoken question that shows up as written words in the chat window, followed by a written answer from Claude, is the expected result of using dictation in the Claude apps for iOS and Android. The user does nothing extra to make the text appear, because the conversion happens automatically. Claude's reply to a dictated prompt is something to read, not something to hear.